# Decision Guide: Improving the Style of Claude's Replies

When an app on Claude Platform produces replies that don't sound right, the next move depends on where you are.

**You know the voice when you see it but struggle to explain it.** Add a few examples to the prompt, each a sample message with the reply you'd want. Examples demonstrate format and tone directly, much as forwarding several sent emails teaches a colleague your style more easily than an explanation would.

**You wrote a style description and the replies still miss.** Avoid another round of rewording. Leave the description where it is and put examples beside it. One coffee company asked Claude for two or three short, friendly, down-to-earth sentences signed by its roaster, Sam, and got a pleasant reply that said more than Sam would. After four of Sam's replies joined the description, the draft read like Sam's own.

**You are adding examples.** Include a sentence that names the qualities Claude should take from them. The coffee company's prompt says, "Match Sam's voice and length."

**A few replies look good and you want broader evidence.** Reading a handful of outputs is a good start. To cover many more messages, use an eval, a test that measures Claude's replies against goals you set. Claude Academy's Introduction to evals course shows how.

| Situation | Action |
|---|---|
| Style is hard to describe | Show examples |
| Description alone falls short | Keep it and add examples |
| Examples are going in | State what to match |
| Many messages need testing | Use an eval |